**Total beginner question: are "adaptive thinking" and "extended thinking" two names for the same Claude feature?**

They're different modes, and the difference is who decides how much thinking happens. In adaptive thinking, the model makes that decision, and you steer it with the effort parameter. Extended thinking is the manual mode found on earlier Claude models, where you set the amount through `budget_tokens`.

In the current lineup, adaptive thinking is always on for Claude Fable 5.2, Claude Opus 5.6, and Claude Sonnet 5.6. Claude Haiku 5.5 supports adaptive thinking too, but it's listed simply as "Adaptive," without the always-on label that the other three carry. For any of these four models, effort is the parameter that steers adaptive thinking.